Yusuf wants a list of everything postponed during his database-driver port. His search turns up only part of it, because some notes say "todo later" and others say "FIXME slow," each written in a different style.

The Claude Code Migration Kit's `templates/RULEBOOK.md` requires every deferred decision to carry a greppable marker, meaning a fixed string that a text search can find:

```
TODO(port):
PERF(port):
BUG(port):
SAFETY:
```

`TODO(port):` holds an open question, `PERF(port):` flags a slow but faithful translation, and `BUG(port):` marks a defect reproduced on purpose. `SAFETY:` goes on every use of the escape hatch, the one allowed route for code that can't be expressed safely. These markers are the queue for later steps of the migration, so the template calls the format load-bearing and says not to vary it. Yusuf rewrites his stray notes in these exact forms.